Months ago, Kenji locked down automation scripts across his company's coding tools. Now Claude's replies sometimes never show up in Slack, although the machines run a recent version and have Python installed.

The Slack sessions come from Claude Tag and run in a Claude Code self-hosted environment, in public beta on Team and Enterprise plans. The reply reminder is a hook the control plane supplies, so a setting that turns hooks off can stop it on the runner, the process that executes sessions. Kenji checks for:

- `disableAllHooks` in `managed-settings.json`, in the runner user's `~/.claude/settings.json`, or in the repository's `.claude/settings.json` or `.claude/settings.local.json`
- `allowManagedHooksOnly` in managed settings
- a `strictPluginOnlyCustomization` that covers hooks, also in managed settings

The hook also needs Claude Code v2.1.229 or later and a working `python3` in the runner image, which he has already confirmed.